# Worked example: deleted IAM roles on a CloudFormation-built EFS bucket

An operations engineer on Claude Platform finds that a cleanup job removed the IAM roles that give Anthropic access to the team's Amazon S3 bucket. The bucket is customer-owned storage for Enterprise Frontier Safeguards (EFS, in beta), it holds a workspace's Sealed Safety Data, and it was created with a CloudFormation stack. The goal is to get the roles back exactly as they were. The engineer considers four moves.

1. **Update the stack, or delete it and deploy it again.** Ruled out. For a CloudFormation setup, the stack must be neither updated nor deleted.
2. **Deploy a second stack for the same bucket.** Also ruled out.
3. **Delete the bucket and create a fresh one with the same name.** A bucket that a workspace has used must not be recreated under its old name while its storage destination is still listed. If the bucket were already gone, the replacement would be a new bucket with a new name.
4. **Contact the Anthropic account team at once.** This is the correct move for CloudFormation, and the engineer makes it.

A colleague suggests switching to a different setup file during the repair. The team's roles have fixed names, such as `anthropic-efs-ingest`, so that same setup is the one to restore. It shouldn't be moved to another file, and the file originally deployed serves as the reference.

Speed matters because of a deletion deadline. On Claude Platform, Anthropic deletes any Sealed Safety Data it hasn't recovered about 72 hours after that data was sent. Had the team been on Claude Platform on AWS, the time could have been shorter, which makes reporting a failure on first notice essential there.